**Thread events in a multiagent session**

`thread_created`, `thread_message_sent` and `thread_message_received` are events on the session event stream of Claude Managed Agents (beta). In a multiagent session, an orchestrator agent delegates tasks to worker agents, and each worker instance runs in its own session thread. Watching these three events on the stream lets you follow such a delegation live, while the session is still running.